Saved `wag` credentials stay where they are throughout a rollback of self-hosted Claude Managed Agents. These are the vault credentials for workload authorization grants (beta) whose API records you saved before undoing the upgrade. The rule covers the credential and also the vault containing it, and it holds even when an error message says to delete the credential. Deleting or archiving either one makes running sessions call the MCP server with another credential or none.